**How do I steer Claude's output without `temperature` or `top_k`?**

*Porting a wrapper that adds `top_k` and `temperature` to every Messages API call by default. Can I leave those defaults in?*

Strip them out. Messages API requests should omit `temperature`, `top_p` and `top_k`, and you guide Claude through prompting instead. Starting with API version `2026-10-21`, including any one of the three returns a 400 error on every model, so a wrapper that injects them would break each call. Earlier API versions aren't a safe harbor either: there, Claude 4.7 and later models and Claude Mythos Preview can return a 400 error for these parameters. Remove all three from the wrapper's defaults and describe the behavior you want in the prompt.